A custom check, a programmable monitor and a monitor exception are the objects in three tool names on a Claude marketplace listing. The matching tools are `action__ADD_CUSTOM_CHECK`, `action__ADD_PROGRAMMABLE_MONITOR` and `action__ADD_MONITOR_EXCEPTION`, and every one begins its action with ADD. They belong to the Sprinto plugin, which its listing presents as help for authorized organization users working on compliance status, audits, controls and more.